The law-student `cold-start-interview` skill in anthropics/claude-for-legal explains why its questions matter: every command in the plugin reads from the configuration that the interview writes. A generic configuration therefore produces generic output, meaning a default outline format, a default drill intensity and exam forecasts "calibrated to no one's actual classes." More specific answers and more uploaded materials, such as outlines, graded essays and old exams, bring the outputs closer to the student's own classes.